Oksana curates the plugins her consulting firm makes available to staff. Before deciding which ones to keep promoting, she wants to know, day by day, which plugins people install and which they actually run.

The Claude platform's beta organization Analytics API answers this with `BetaAnalyticsPluginActivity`, which reports per-plugin install and invocation activity for a given day. To break the numbers down further, she picks a dimension from `BetaAnalyticsPluginGroupBy`, the type that lists how plugin activity can be grouped:

```
BetaAnalyticsPluginGroupBy = "product" or "rbac_group_id" or "user_id"
```

Grouping by `"product"` shows which product a plugin is used in, `"rbac_group_id"` splits activity by group, and `"user_id"` splits it by individual user. Those three are the available grouping values for plugin activity.